**Which settings put a real ceiling on subagent nesting, parallelism, and spend in Claude Code or the Claude Agent SDK? I can't find them in my install.**

There are three deterministic caps, useful because Claude Opus 5 delegates more readily than earlier models:

- `CLAUDE_CODE_MAX_SUBAGENT_SPAWN_DEPTH`: environment variable for subagent depth.
- `CLAUDE_CODE_MAX_CONCURRENT_SUBAGENTS`: environment variable for how many subagents run concurrently.
- `max_budget_usd`: the Claude Agent SDK option for spend, spelled `maxBudgetUsd` in TypeScript.

If they are missing, your install may be out of date, since older versions of Claude Code don't have them. Update Claude Code, and any SDK version you have pinned, before you point the harness at Claude Opus 5.